Before adding "ask the user, then continue" behavior to a ticketing server, Dmitri wants to watch working examples instead of writing throwaway servers.

The MCP Inspector repository ships one. Its `mrtr-showcase-http.json` config bundles every shape of multi-round tool results (MRTR) in one modern (2026-07-28) server. MRTR lets a tool return `input_required` with an embedded request, which the client answers before retrying the call. With the repository cloned and its test servers built, he starts it from the repo root:

```bash
node test-servers/build/server-composable.js --config test-servers/configs/mrtr-showcase-http.json
```

He connects with **Protocol Era** set to `modern`, since the default is `legacy`, and tries three tools:

- `mrtr_confirm` runs a single elicitation round.
- `mrtr_two_step` runs two elicitation rounds, threaded through `requestState`.
- `mrtr_sample` embeds a sampling request, which is routed to the Sampling panel.